**What can go in a `predefined_agents` list? Can an agent list itself?**

It can. In the beta Claude Managed Agents API, each entry in a `predefined_agents` list has the type `BetaManagedAgentsMultiagentPredefinedAgentParams` and takes one of three forms. The simplest is a plain string containing an agent ID. The second is an `agent` reference (`BetaManagedAgentsAgentParams`), which may include an optional `version`. The third is `self` (`BetaManagedAgentsMultiagentSelfParams`), which stands for the agent that owns the configuration, and that is how an agent names itself.